Projects in Claude Cowork group related tasks into persistent workspaces. Each project has its own files, links, context, instructions and memory. Cowork is Anthropic's product for handing Claude complex, multi-step knowledge work on paid plans, and projects are the way to organize the tasks in it that belong together.